**Worked example: a reused Entra app registration breaks a Claude API token exchange**

A team runs a pod on Azure Kubernetes Service with Entra Workload Identity and federates it to the Claude API. For the token audience they reuse an app registration already in their Microsoft Entra tenant. Their federation issuer uses `https://login.microsoftonline.com/<TENANT_ID>/v2.0`, and their federation rule (the conditions a token must meet to be exchanged) matches on `azp`.

The exchange returns a `401` `authentication_error` saying only `Authentication failed`. An engineer reads the deny reason on the Claude Console's authentication history page, at `platform.claude.com/keys/workload-identity?tab=history`, and then decodes the Entra-issued token. Its `ver` claim is `1.0`. The reused registration never set `requestedAccessTokenVersion`, and Entra issues v1.0 tokens in that case. A registration with `api.requestedAccessTokenVersion: 2` would have yielded v2.0 tokens.

The team keeps the v1.0 tokens and adjusts the Anthropic side:

- The token's `iss` is `https://sts.windows.net/<TENANT_ID>/`, so that exact string becomes the `issuer_url`. Discovery mode remains usable because the v1.0 and v2.0 issuer URLs share a JWKS.
- In the **Connect workload** wizard, the matching **Token issuer** choice is **v1 (sts.windows.net)**. The other option, **v2.0 (login.microsoftonline.com)**, is for v2.0 tokens.
- The `azp` match is replaced with `appid`, the claim where a v1.0 token places the calling identity's client ID. No token contains both claims, so the original rule could not have passed.
- The rule's `audience` is set to the decoded `aud`, which for a v1.0 token is the identifier URI passed as `resource`, here `api://<APP_ID>`.

They then rerun the exchange from the pod to confirm the fix.